**The per-file size limit for on-demand instruction files in Claude Code**

The per-file size limit governs how much Claude receives of an instruction file that loads on demand, such as a subdirectory `CLAUDE.md` or a path-scoped rule. For a file over the limit, Claude gets only the start, and that portion ends with a note telling it to read the rest with the Read tool. The later instructions stay out of context until Claude chooses to read them. Before v2.1.309, Claude Code didn't apply this limit to on-demand files.